A newsletter platform for neighborhood associations runs one agent job per issue, and each job saves a formatted draft plus a few charts. To work out which files came from which job, the developer makes the agent prefix every filename with a date and then matches those prefixes in code.

Claude Managed Agents can do that sorting already. A session is one run of an agent in a container, and what the agent writes to `/mnt/session/outputs/` is reachable through the Files API. The List operation takes a `scope_id` filter that narrows the results to the files that session wrote to that directory. The SDK call also passes the Managed Agents beta, shown here in TypeScript syntax:

```ts
const files = await client.beta.files.list({
  scope_id, // identifies the session for this issue
  betas: ["managed-agents-2026-04-01"],
});
```

Over HTTP the same request is `GET /v1/files?scope_id=...`. The filename prefixes can be dropped.